Students reviewing a Multistate Bar Examination (MBE) practice answer need to know when the rule behind the right choice is shaky. For that reason Claude is instructed to mark any such rule it lacks confidence in, and to do so liberally:

```
[VERIFY: rule — confirm against your prep course outline]
```

No MBE answer explanation is exempt from this check. The requirement appears in bar-prep-questions, a skill of the law-student plugin that Anthropic publishes in its claude-for-legal GitHub repository.